**If a role on Claude Platform on AWS only has `Get*` and `List*`, it just sees names, IDs and statuses, correct?**

It sees more than that. The IAM actions in the `aws-external-anthropic` namespace follow the AWS `VerbNoun` convention, which lets those two wildcards form a clean read-only boundary. Read-only still reaches actual content, though, through four actions that `Get*` matches:

- `GetFile` allows downloading file bytes.
- `GetSkill` allows downloading skill bytes.
- `GetBatchInference` allows downloading message batch results.
- `GetSession` allows reading a session's event stream, which is its conversation history.

A role holding these wildcards can therefore retrieve data as well as metadata.